To debug a failed session in a Claude Code self-hosted environment (public beta for Team and Enterprise plans), start with the separate debug log that the session's child process wrote. Its tail is shown next to the session in claude.ai/code. The log also stays on the runner's disk, with its location printed in the runner log, except when the runner was launched with `--remove-session-state`.